Near the end of connecting an AWS account to Anthropic, the admin of a marketing-copy platform hits a question about the account's purpose. She's tempted to pick anything and fix it later.

The platform sends user profile IDs, one for each agency it serves, on Claude requests to Amazon Bedrock. Linking the account in Anthropic's Verification Portal lets Anthropic tie those IDs to the platform's user profiles. When the person who started the link returns to complete verification, the portal might ask what the account is used for. An account that serves end customers, as this one does, calls for **Customer use**.

Picking carefully saves trouble, since changing the answer afterward might require Anthropic support. The portal might ask the same question for a Google Cloud project on Claude Models on Google Cloud (Google managed).